**Testing an MCP login from a Google Cloud project**

Arjun works at a retailer that reaches Claude through Google Cloud (Anthropic managed). He authenticates with `gcloud` and needs to confirm that a stored MCP login still works before a demo.

The beta `mcp_oauth_validate` endpoint probes an MCP OAuth credential in a vault against its configured MCP server. On Google Cloud (Anthropic managed), the POST goes to `claude.googleapis.com`:

```bash
curl https://claude.googleapis.com/v1/projects/$ANTHROPIC_GOOGLE_CLOUD_PROJECT/locations/global/workspaces/$ANTHROPIC_GOOGLE_CLOUD_WORKSPACE_ID/invoke/v1/vaults/$VAULT_ID/credentials/$CREDENTIAL_ID/mcp_oauth_validate \
    -X POST \
    -H 'Content-Length: 0' \
    -H 'anthropic-version: 2026-10-21' \
    -H 'anthropic-beta: managed-agents-2026-04-01' \
    -H "Authorization: Bearer $(gcloud auth application-default print-access-token)"
```

The project, the `global` location and the workspace ID sit in the URL ahead of `invoke`, and the vault path follows. The bearer token is whatever `gcloud auth application-default print-access-token` prints. The request has an empty body, marked by `Content-Length: 0`, and carries the version header and the Managed Agents beta header.